For a monthly report, the operator of a real-estate listing generator must show what share of Claude API calls got prioritized handling under the company's existing Priority Tier commitment. She has been guessing from response times.

No guessing is needed, because the Messages API response states the assigned tier. Its `usage` object carries a `service_tier` field next to the token counts:

```json
{
  "usage": {
    "input_tokens": 410,
    "cache_creation_input_tokens": 0,
    "cache_read_input_tokens": 0,
    "output_tokens": 585,
    "service_tier": "priority"
  }
}
```

Here `"priority"` means the request was assigned to Priority Tier, the tier prioritized over all other requests. Logging this field with `input_tokens` and `output_tokens` for every listing gives her an exact tally. Service tiers are a legacy feature, and Priority Tier commitments are no longer available for purchase.